**`role: "system"` messages and the router's job**

`role: "system"` messages are accepted only by select Claude models; Claude Opus 4.7 rejects them with a 400 error. The code that picks the model should keep these messages in stored history and strip them only from requests to a model that refuses them, putting any needed instructions or tool changes into that request's top-level system prompt and tools. On the Claude API, this temporary edit is safe on models without preserved thinking, since the prefix check, which detects changes ahead of a thinking block, skips those models and their blocks.